**Your own server certificate, Your own CA, Setup token**

**Your own server certificate**, **Your own CA** and **Setup token** are the certificate options for a Claude Enterprise MCP tunnel, listed in the order to consider them; take the first that fits. The first keeps the certificate authority (CA) key out of the deployment, at the cost of creating a dedicated CA and issuing and renewing the certificate yourself. The second suits a deployment that can't have a setup token or reach `api.anthropic.com`. The third covers the remaining cases. With the second and third, the CA key is in the deployment.